Priya, a paralegal, opens the import wizard in Claude Desktop on third-party (3P) to bring over her claude.ai chats and projects. She clicks **Import** and, in place of progress on her chats, sees **Downloading the program that converts your chats…**. She wonders whether she picked the wrong option.

Nothing is wrong with her choice. Claude Desktop runs each claude.ai import through the Claude CLI binary, a helper program that also runs conversations. Her computer doesn't have the version of that binary the app needs, so the app is trying to download it first, and the wizard shows this text while she waits. This download at the moment of clicking **Import** happens in Claude Desktop 4.23118.0 or later. Priya only needs to wait while it runs.